# Decision guide: which point and which tab a browser action uses

Mouse actions in the browser toolset of the Claude beta Messages API raise two questions: where on the page to act, and in which tab.

## Is an element or a position being clicked?

`left_click` (input type `BetaBrowserLeftClickInput`) supports both. It left-clicks at a viewport coordinate, or on an element by reference. An element reference is a string such as `"ref_7"` returned by a prior `read_page` or `find` result.

## How is a position written?

A position is a `BetaBrowserCoordinateTarget`, a point in the browser viewport:

```json
{ "type": "coordinate", "x": 640, "y": 90 }
```

The unit is viewport pixels, which is the same frame as a full-viewport screenshot. This point lies 640 pixels from the viewport's left edge and 90 pixels from its top edge. The minimum for both `x` and `y` is 0.

## Is the active tab the right one?

The inputs of `left_click_drag` and `left_mouse_down` accept `tab_id`, an optional field that holds a string or null.

- To act on the active tab, leave `tab_id` out. The active tab is the default when the field is omitted.
- To act on a specific tab, name it in `tab_id`.

## Which tabs are open?

The `list_tabs` action, with input type `BetaBrowserListTabsInput`, answers this. It lists all open tabs and gives three things for each one: the tab_id, the title and the URL.